**Following a self-hosted work item through its lifecycle**

Creation, acknowledgement, start, latest heartbeat, stop request and stop each have a field on a work item, the unit of work in a self-hosted environment. In that order they are `created_at`, `acknowledged_at`, `started_at`, `latest_heartbeat_at`, `stop_requested_at` and `stopped_at`. All six appear in the example item returned by Get Work Item, the Claude API's beta endpoint at `GET /v1/environments/{environment_id}/work/{work_id}`.